**Making sure a reference genome is installed before an nf-core run**

To find out whether a reference genome is available before launching an nf-core pipeline on real sequencing data, the nextflow-development skill (bio-research plugin, Anthropic's knowledge-work-plugins repository) runs a check first and downloads only when the genome is missing. For the mouse genome GRCm39, the two commands would be:

```bash
python scripts/manage_genomes.py check GRCm39
python scripts/manage_genomes.py download GRCm39
```

Both commands come from `manage_genomes.py`, and they make up sub-step 5a of the skill's Step 5.